**Q: I installed a mod from a marketplace and it seems dead. A coworker said Claude Code prints a dim error line in the transcript, but I don't see one. Am I missing something?**

Your coworker is describing sessions that hot-reload a plugin directory, such as an interactive session started with `--plugin-dir`. Any other interactive Claude Code session, including one running a mod installed from a marketplace, writes the line about a mod problem to the debug log instead.

To get a debug log, start the session with the debug flag:

```bash
claude --debug
```

Then look in the log for the line that names your mod. Claude Code writes it in cases like a code error that stops loading, a skipped hook, or a refusal by another mod.